Bitmovin, the plugin in the Claude marketplace that teaches Claude to integrate the Bitmovin Web Player SDK, carries the developer tier Verified. The marketplace explains the label this way: "Verified plugins come from developers whose identity Anthropic has verified." The tier therefore describes the identity of the plugin's developer.